While preparing a comparison of several Claude models, a QA lead notices that every benchmark conversation has two sides: the agent he is testing and a pretend customer played by another model. He wonders whether to change both each time he tries a new candidate.

For the tau2-bench sweep in the "Picking the Right Model" workshop, the setup guide says to change only the agent. He swaps `--agent-llm` for each cell in the grid, a cell being one combination of model, thinking and effort, and keeps `--user-llm` fixed on Haiku:

```bash
tau2 run \
  --domain airline \
  --agent-llm anthropic/<MODEL_UNDER_TEST> \
  --user-llm anthropic/claude-haiku-4-5 \
  --num-tasks 20 \
  --num-trials 1
```

The guide's reason is that the simulated user should be a constant. With `anthropic/claude-haiku-4-5` playing the customer in every cell, each agent configuration faces the same user model, whichever model fills `<MODEL_UNDER_TEST>`.